Sending one million input tokens to Claude Opus 5.6 costs $4 at the base rate, and one million output tokens cost $20. The same amounts are $8 and $40 on Claude Fable 5.2, $2 and $10 on Claude Sonnet 5.6, and from $0.10 and from $0.50 on Claude Haiku 5.5. Claude Platform writes this per-million unit as MTok, which is why a rate of $5 for every million tokens appears as $5 / MTok.